A wine-pairing kiosk for grocery stores calls Claude through Microsoft Foundry (hosted on Azure). Once in a while the screen stays empty after a shopper's question, although the call succeeded. The developer wonders which models there can do this.

The likely cause is a classifier refusal. Safety classifiers check requests and responses, and when one declines, the Messages API returns HTTP 200 with `stop_reason` set to `refusal` and no answer or only part of one. On Microsoft Foundry (hosted on Azure), classifier refusals have the status Available. The model list is the shortest of any platform, with five entries: Claude Opus 5.5, Claude Opus 5, Claude Sonnet 5.6, Claude Sonnet 5.5 and Claude Haiku 5.5.

The kiosk should read `stop_reason` before showing content. A refused request can go to another model, which has its own safeguards and can usually answer.